**`mcpWriteToolsAlwaysAllowEnabled`**

`mcpWriteToolsAlwaysAllowEnabled`, set to `false`, ends standing approvals in the Claude tab of Claude Desktop on 3P, but only for MCP tools that their server doesn't mark as read-only. It requires version 19.9903.0 or later. Users can still approve such a tool for the rest of a task. Outside the key's reach are scheduled-task runs, tools that `toolPolicy` sets to `"allow"`, and local Code sessions, although from 20.12914.0 it does cover the built-in Microsoft 365 connector's write tools in local Code sessions. In Auto mode the key adds no prompt, and the safety classifier still decides.